A fetched web page or another agent's output might begin with `/`, and forwarding it carelessly could run it as a command. With the TypeScript Agent SDK, the application prevents that by setting `client_composed` to `true` on the message. Content the user didn't author should also travel as a separate message, not mixed with the user's words. That message carries no `origin` value, and the flag that marks it as not coming from the user is `isSynthetic: true`.